# Local Docker in the claude-cookbooks hosting tiers

Anthropic's claude-cookbooks repository on GitHub contains a directory, `claude_agent_sdk/hosting`, that takes the research agent built in the notebook `00_The_one_liner_research_agent.ipynb` and deploys it in three tiers: local Docker, Modal and Kubernetes. The agent, the container image and the HTTP interface are the same in each tier. Only the operational machinery around the container changes. Tier 1, called Local Docker, runs the shared image locally.

Tier 1 can be used in two ways. The first path is the ephemeral mode, which involves no server. The container handles one prompt in one process and then exits. That pattern fits job-shaped work, meaning tasks such as batch processing or a one-off analysis, in which no conversation has to be resumed afterwards.

The second path is the hybrid mode, which runs a server and keeps sessions. A session here is a conversation identified by a session ID, to which further messages can be sent. Hybrid mode is launched from the `claude_agent_sdk/hosting/docker/` directory:

```bash
cd claude_agent_sdk/hosting/docker/
docker compose up --build
```

This command starts the FastAPI server and mounts the host folder `./sessions` at `/data` inside the container. Because of that mount, conversations survive container restarts.

The two paths therefore differ in how long the process lives and in what it keeps. An ephemeral run ends after its single prompt, while a hybrid deployment accepts messages over HTTP and keeps its conversations in a folder on the host.